**Q: I've built chat integrations before, and my plan for a Zoom Chatbot API slash command is to break the command text into arguments on my backend instead of trusting the client to do it. Is that the recommended approach?**

Yes. The team-chat skill in the Zoom plugin, a partner-built Claude plugin in Anthropic's knowledge-work-plugins repository, lists client-side parsing among its pitfalls for Team Chat slash commands and advises parsing on your server. This fits the pattern the skill describes: when a user runs the command, your webhook receives a `bot_notification` event (or equivalent) with the command text, and your app then parses the arguments and replies with a message card.